`predefined_agents`, nested under `subagents` in the optional `multiagent` object, holds the roster that a Claude Managed Agents agent may delegate to. The object is passed to `agents.create()` in this shape:

```
{type: "multiagent_20261001", subagents: {type: "enabled", predefined_agents: [...]}, workflows: {type: "enabled"}}
```

The `workflows` part governs dynamic workflows, which are on unless disabled. Runs call for one more step, which is adding the system-prompt line for them.